Before an Owner revokes a certificate authority (CA), a team running its Claude Enterprise MCP tunnel with Helm needs the 64-character SHA-256 fingerprint of the CA in each install. Provided the release is 3.0.0 or newer and the install doesn't use your own server certificate, the fingerprint comes from the `ca.crt` entry of the `mcp-tunnel` secret:

```bash
kubectl -n mcp-tunnel get secret mcp-tunnel -o jsonpath='{.data.ca\.crt}' | base64 -d |
  openssl x509 -noout -fingerprint -sha256 | cut -d= -f2 | tr -d : | tr A-F a-f
```

Both occurrences of `mcp-tunnel` change to your install's name if you chose a different one.